A marketing agency's moderation tool has a "hide for now" switch. A manager asks the developer to use it on a caption-writing plugin that a copywriter built in a personal marketplace and shared with colleagues.

The Claude Enterprise Plugins API has no temporary option for this case. A member-owned plugin cannot be withheld through the API except by deleting it, and deletion works only if its marketplace is `manual`. The reversible method, setting installation settings to `not_available`, applies to organization-owned plugins, and a member's shares are read-only through the API.

The only action the tool can offer is `DELETE /v1/organizations/plugins/{plugin_id}` with the `write:plugins` scope. That removes the plugin and all its versions permanently, withdraws its shares, and makes it disappear for the copywriter too.